**Local MCP servers in a Claude Desktop on third-party (3P) export**

An imported local MCP server brings its command but not the program that the command runs, and the command keeps the paths of the old device. The user either installs the programs at the same paths on the new device or changes the paths in the config file. Blocked tools are not carried over either: a tool blocked on the old device is not blocked on the new one. To block it again, go to **Plugins > Your plugins > Show all**, select the server, and open the **Permissions** tab.